**Q: How do I fix "subagent_type is required" in Claude Code? Older logs of mine show a different error for what looks like the same call.**

Usually no fix is needed. The error appears when Claude calls the Agent tool without a `subagent_type` in a session that lacks the general-purpose subagent. Because the message lists the subagents that the session does have, Claude can retry with one of them.

If Claude keeps failing, undo whichever setup removed the fallback. Either add `general-purpose` to the main-thread agent's `tools: Agent(...)` allowlist, or unset `CLAUDE_AGENT_SDK_DISABLE_BUILTIN_AGENTS`, which removes every built-in subagent when set to `1` in non-interactive mode.

Your older logs probably show the earlier wording. Before Claude Code v2.1.235, the same call failed with `Agent type 'general-purpose' not found`.